One use of Claude Platform's Models API is finding out which Claude models can run without thinking. The procedure is explained at `https://platform.claude.com/docs/en/build-with-claude/thinking.md`. The same page identifies the models that write progress updates and describes the thinking display options, including the beta headers that go with them and how they behave when a response is streamed.